**Q: I'm new to Claude Academy. Does finishing the lessons in Teaching AI Fluency earn me something, or is there another step?**

There is one more step: the final quiz. In Teaching AI Fluency, the completion badge is tied to passing that quiz, which means scoring 80% or higher on its 12 questions. When you pass, Claude Academy adds the completion badge to your account. A score under 80% is not a pass, so that is the number to aim for if the badge is your goal. After it has been added, your account is where you view the badge and share a verifiable link to it.